The head of research at a mid-sized asset manager asks a practical question before a planning meeting: beyond reading and summarizing, what can an AI system actually do for his analysts? Anthropic's guide "The AI investment firm" names three abilities for Claude in front-office research and diligence. Claude can update models, the financial workbooks that analysts maintain. It can use connectors, which are links to outside data and document systems, to pull the data it needs. It can also run scheduled tasks overnight. The guide's earnings-night example combines all three: a scheduled agent reads a company's release, transcript and filings through connectors, updates the team's model, and drafts a note that the analyst finds at the start of the day.